**IM directory groups and contact invitations in Zoom's granular scopes**

The Zoom plugin, kept under `partner-built/zoom-plugin` in Anthropic's knowledge-work-plugins repository, is a Claude plugin for planning, building and debugging Zoom integrations. It includes a granular OAuth scopes reference, taken from Zoom's developer documentation, that pairs Zoom API endpoints with scopes. A granular scope is a colon-separated string such as `contact_group:read:group:admin`, which begins with a prefix and may end with a suffix.

Although the IM Groups endpoints are filed under Team Chat, their scopes begin with `contact_group:` rather than `team_chat:`. Every one of these endpoints, which manage IM directory groups, appears twice in the reference: once with an `:admin` scope and once with a `:master` scope. None has an unsuffixed form.

Five scope stems cover the groups themselves. Creating a group takes `contact_group:write:group`, retrieving one takes `contact_group:read:group`, updating one takes `contact_group:update:group`, and deleting one takes `contact_group:delete:group`. Listing groups uses `contact_group:read:list_groups`. A stem is completed by its suffix, so group creation is written as `contact_group:write:group:admin` or `contact_group:write:group:master`.

Three further stems cover the people in a group, and they are completed with `:admin` or `:master` in the same way. Members are added with `contact_group:write:member`, a member is deleted with `contact_group:delete:member`, and the member list is read with `contact_group:read:list_members`.

The Invitations category, which follows IM Groups, returns to the `team_chat:` prefix. Its single endpoint, "Send new contact invitation", is listed with `team_chat:write:contact_information` and `team_chat:write:contact_information:admin`. It therefore has the unsuffixed form that the IM directory group endpoints lack, and it has no `:master` form.